Marcus leads a support team and opens nearly every Claude conversation with a short request about his issue tracker. He notices that Claude often looks for the right action first, and he would like it to skip that lookup where possible.

He can try **At the start of every chat**, an option in the **Connectors in new chats** menu under **Settings > Capabilities** on claude.ai or in the Claude desktop app. His tracker is linked through a connector, which gives Claude tools, the actions it can take in the service. Under this option, Claude can use a tool in some chats with no search beforehand.

Two limits apply. The lookup does not disappear everywhere, because in other chats Claude still searches for a connector's tools. Loaded tools also take space, so Marcus has less room left in the chat for his messages and files.